**Our admin key is the most powerful credential we have, so surely it can read Claude session transcripts, and maybe edit them too?**

It can do neither. The Compliance API for Claude Enterprise has two session endpoint families, local (sessions on users' machines) and remote (sessions in the cloud), and neither accepts Admin API keys, the ones prefixed `sk-ant-admin01-...`. A request authenticated that way gets 403 Forbidden. Use a Compliance Access Key with the `read:compliance_user_data` scope instead. Editing is unavailable with any credential, since both families are read-only: they list sessions and return transcripts, and they don't change them.